**Hyphens, not underscores: picking a header for your verdict server**

An underscore disqualifies a header name in Claude Enterprise Inference hooks, which expect `-` in its place along with standard HTTP token characters. The value has its own constraint and must be printable ASCII. Several families of names are already taken: the `X-Anthropic-*` prefix, the `webhook-*` signature headers, client-address headers like `X-Forwarded-*`, cookie and proxy headers, and request-framing headers like `Host` and `Content-*`. These rules govern **Custom request headers**, the setting that adds static headers to verdict requests sent to an AI security server.